"It says 401, so I fetched a fresh token, and it still says 401," writes a contractor working on a ski-rental booking assistant. The failing call asks whether a resort is still paying for its own Claude usage.

That call is the status check of Linked billing, part of the Claude Platform OAuth beta: `GET /v1/user_profiles/{id}`. A `401` from it, or from the unlink endpoint `POST /v1/user_profiles/{id}/unlink`, comes down to one of three things:

1. The request carried no credential.
2. The credential it carried is invalid.
3. The federation rule behind the credential doesn't grant `workspace:developer`.

A fresh token from the same rule can't fix the third cause. The contractor should confirm that the operator service account's access token is actually being sent, then inspect the Workload Identity Federation rule that issued it. `workspace:developer` is the default scope for such a rule.